**Self-test: five questions on EFS for Google Cloud's Agent Platform**

These questions concern Enterprise Frontier Safeguards (EFS), which is in beta and keeps encrypted copies of covered prompts and responses in the customer's Cloud Storage buckets.

**1. A team's only Claude Console organization is managed through a cloud provider. Can it set EFS keys and buckets?**
No. The data controls API, the beta API on the Claude API that sets them, needs a Console organization that is not managed through a cloud provider. Two further conditions apply: proof of ownership for each project that sends requests or holds a key or bucket, and Anthropic's approval to set keys and buckets. The account team's setup guide shows how to satisfy all three.

**2. A Go service swaps a bucket setting and finds nothing new in `RetiredBuckets`. Does that prove the change failed?**
It does not. A bucket is added to that list (`retired_buckets` in its base spelling, `retiredBuckets` in Java and PHP, `RetiredBuckets` in C# and Go) only once EFS has quit using it for new data. The old bucket must keep working meanwhile.

**3. Does Access Transparency cover requests to Claude Models on Google Cloud (Google managed)?**
No, those requests are outside its coverage.

**4. An engineer reads about Safety Cases on one of Anthropic's other EFS pages. Is that the right guidance for Agent Platform?**
Those pages describe the Claude Console. For Agent Platform, the Anthropic account team answers questions about Safety Cases, Transcripts, storage and keys.

**5. A company wants its own customers to have EFS on Google Cloud. Which procedure applies?**
The Google Cloud setup steps for platforms, which take the place of the standard Agent Platform setup in that case.